The Compliance API controls whether you can read Access Transparency events, but not whether Anthropic records them. These events, of type `anthropic_access`, note each covered view of your Claude Platform data by someone at Anthropic. With the Compliance API off, Anthropic keeps recording them, and they become readable once you turn it back on. Your organization's other activity is treated differently: it isn't recorded while the Compliance API is off, and it can't be recovered later.